To judge whether a table's data is current, an analyst can check its most recent update, how often updates are expected, whether records load later than the events they describe (a lag between event time and load time), and whether the time series has gaps. Those four checks are what the `/explore-data` skill calls its timeliness assessment. The skill is included in the data analyst plugin of Anthropic's knowledge-work-plugins GitHub repository.